Productivity is a plugin listed in the Claude marketplace. Its listing describes three jobs for it: managing tasks, planning the user's day, and building up a memory of important context about the user's work. The plugin also syncs with the user's calendar, email, and chat, which the listing says is meant to keep everything organized and on track.